An analyst on a finance operations team, Lucía, is asked to explain what an agent run consumed. Her manager has two questions: how many tokens went into creating prompt-cache entries, and how often the agent invoked tools that execute on the server.

The beta Managed Agents Sessions API on the Claude platform answers each question with its own object. `BetaManagedAgentsCacheCreationUsage` reports prompt-cache creation token usage, broken down by cache lifetime. `BetaManagedAgentsServerToolUsage` reports the cumulative count of server-executed tool invocations, broken down by tool.

The two measure different things. The first counts tokens and splits them by cache lifetime, while the second counts invocations and splits them by tool. Lucía gives each its own table in her report. Because the tool count is cumulative, she treats it as a running total.